**Our marketing app has no chat window, just "describe a scene, get a video" and a document writer with edit requests. Surely neither is promptable?**

Both are typical promptable offerings on Claude Platform, where the promptable or non-promptable label depends on what end customers can do. A video generator lets them describe any scene and returns a video of whatever they described. An open-ended drafting tool lets them request a document and then direct edits to any part of it, which yields text on any subject they steer it to. The missing chat window doesn't alter either set of capabilities. Should your versions behave differently from these typical ones, classify them by what your end customers can actually do.